Only the five people in procurement should be able to approve purchase orders at a manufacturing firm. A developer has made the purchasing system's MCP server reachable from Claude and has simply avoided telling other departments about it, hoping that keeps them out.

That workaround fails with an MCP tunnel in Claude Enterprise. A route is the path along which the tunnel's proxy forwards a request to an MCP server, and Claude can call a route on behalf of any member. The tunnel itself also doesn't authenticate to the MCP servers behind it.

The restriction therefore has to live on the purchasing server. The developer should require OAuth sign-in on that MCP server and restrict access there to the five procurement members. Any other server behind the same tunnel that needs a limited audience must enforce its own restriction too.